**Account team confirmation for Claude Opus 5.6**

An Anthropic account team's confirmation of eligibility lets an organization use Claude Opus 5.6 under legacy zero data retention (Legacy ZDR) for its own internal use and for non-promptable offerings, with no additional terms to sign with Anthropic. This holds for direct customers and for those using Claude through a cloud provider. Promptable offerings are different: the organization must first accept the Platform Zero Data Retention terms, unless terms it already signed cover the model.